On a bike-rental chatbot, an engineer notices that tool results get added to the conversation on some turns and not on others. The missing ones line up with turns where his loop added a message of its own. He is using the tool runner, the beta helper in the Claude SDKs that runs tools and resends requests to the Messages API, and this is how it is designed to work.

After the loop body returns, the runner looks at its message history. If the history is untouched and Claude's message holds tool calls, the runner appends the assistant message plus the tool results and continues. If the history is untouched and the message holds no tool calls, the loop exits. If the code changed the history, the runner skips its automatic append and sends the state exactly as the code left it.